Claude Sonnet 5.6 (`claude-sonnet-5-6`) targets three kinds of work when the task is well scoped: coding, agents, and enterprise workloads. On the coding side, typical jobs are bug fixes and targeted code generation. Beyond code, Claude Sonnet 5.6 is commonly used for data analysis, content creation, visual understanding, and agentic tool use, meaning an agent calling tools to carry out its task.